**The `\$` escape in Claude Code skills**

`\$` is an escape sequence for skills, added in Claude Code 2.1.163 on June 4, 2026. In a command body, it produces a literal `$` character in front of a digit. A backslash goes directly before the dollar sign, so the line below yields the text "$5":

```
The sample item costs \$5.
```